The Zoom plugin's Cobrowse SDK get-started guide, in Anthropic's knowledge-work-plugins repository, names three prerequisites for integrating the Zoom Cobrowse SDK into a website. The first is SDK Universal Credit on the Zoom account. The second is an SDK Key and Secret. The third is a token server for JWT (JSON Web Token) generation. The guide lists these ahead of its integration steps for customer-initiated collaborative browsing sessions.